**Q: I'm new to Claude Code hooks and keep seeing `additionalContext`, `systemMessage` and PermissionDecision in a teammate's scripts. When did each one show up?**

Two releases in late July 2025 account for all three. Claude Code 1.0.59 (July 23, 2025) exposed PermissionDecision to hooks, including the "ask" value. That same version gave the UserPromptSubmit hook support for `additionalContext` in its advanced JSON output. A week later, version 1.0.64 (July 30, 2025) added the `systemMessage` field to hook JSON output, intended for displaying warnings and context.

Note the difference in scope: the `additionalContext` change in 1.0.59 was specific to UserPromptSubmit, whereas `systemMessage` was added to hook JSON output. Scripts using all three need at least 1.0.64.